**Questions and Answers About How MacOS-MCP Works**

*What is MacOS-MCP?*
It is an MCP (Model Context Protocol) server, listed in the Claude marketplace, through which AI agents interact with the macOS desktop.

*How does MacOS-MCP reach applications and windows on a Mac?*
It uses the macOS Accessibility API and the Quartz event system. Through these two native interfaces it interacts with applications, with windows and with user interface (UI) elements. The listing calls this feature "Native macOS Integration."

*How many tools does MacOS-MCP provide, and what are they called?*
There are eleven. In alphabetical order they are App, Click, Move, Notification, Scrape, Scroll, Shell, Shortcut, Snapshot, Type and Wait.

*Which two tool names are easy to confuse?*
Scrape and Scroll are separate tools in MacOS-MCP, as are Shell and Shortcut. All four count toward the total of eleven.

*What role does UV play?*
UV is the package manager that MacOS-MCP depends on. The server uses it to run its package inside a managed Python environment.

*What installation command does the MacOS-MCP listing give?*
The command downloads the UV install script with `curl` and pipes it to `sh`:

```
curl -LsSf https://astral.sh/uv/install.sh | sh
```

*Where are fuller installation instructions?*
For detailed instructions, the listing points readers to the UV documentation, which is at https://docs.astral.sh/uv/.